A controller is handed a single total for a custom job and cannot tell whether it will hold up when someone questions it. The quote-build skill in the Claude for Manufacturing plugin addresses this with one rule for Claude: "The cost basis is shown, always." The cost basis is the record of what the price is made of and where each figure came from.

The skill gives its own example. A quote that says $14,720 is useless. One that says "$14,720, of which $6,100 is material at the price we paid on PO-8841 in June, plus 8% scrap" is defensible, because the material figure points to a named purchase order. The controller finds this detail on the internal cost-basis sheet that the skill assembles alongside the customer quote, which itself carries no hours, rates or basis labels.